**Worked example: one coding agent, four platforms**

A team's coding agent runs test suites that take minutes. It uses async tools on the Messages API, so its application reports a test call as running, lets Claude continue, and sends the results later. The agent runs on Claude Opus 5.6, and the team checks four platforms.

**Claude API.** Claude Opus 5.6 is supported. The full set is Claude Opus 5.6, 5.5, 5, and 4.8; Claude Sonnet 5.6, 5.5, and 5; Claude Haiku 5.5; Claude Fable 5.2, 5.1, and 5; and Claude Mythos 5.2, 5.1, and 5, for 14 in total.

**Claude Platform on AWS.** Claude Opus 5.6 works here too. The 11 models are Claude Opus 5.6, 5.5, 5, and 4.8; Claude Sonnet 5.6, 5.5, and 5; Claude Haiku 5.5; and Claude Fable 5.2, 5.1, and 5. Every Mythos model is absent.

**Amazon Bedrock.** Claude Opus 5.6 isn't listed. The 10 models are Claude Opus 5.5, 5, and 4.8; Claude Sonnet 5.5 and 5; Claude Haiku 5.5; Claude Fable 5.1 and 5; and Claude Mythos 5.1 and 5. Claude Fable 5.2, Claude Mythos 5.2, and Claude Sonnet 5.6 are missing as well. Amazon Bedrock (bedrock-runtime) has a separate list.

**Microsoft Foundry (hosted on Azure).** Claude Opus 5.6 is again absent. Support covers Claude Opus 5.5, 5, and 4.8; Claude Sonnet 5.6, 5.5, and 5; and Claude Haiku 5.5, with no Fable or Mythos models.

To use one model on all four platforms, the team can choose among six: Claude Opus 5.5, Claude Opus 5, Claude Opus 4.8, Claude Sonnet 5.5, Claude Sonnet 5, or Claude Haiku 5.5.